**`managed-settings.json` alongside Group Policy or a macOS profile**

`managed-settings.json` loses most of its effect by default when an organization also delivers Claude Code settings through Group Policy on Windows or a configuration profile on macOS: Claude Code ignores most keys in the file. All of the file's keys, including the Claude apps gateway login keys `forceLoginMethod` and `forceLoginGatewayUrl`, therefore need to be placed in that policy or profile too. The file is still worth deploying, since Claude Code on Windows can use it when it can't read the registry.